`thread.update()` replaces the arguments that carry over from a stopped call on a message thread (beta) in the Anthropic Python SDK. With `resumption` enabled, a call whose reply stopped early hands its arguments on to the resume. Use `thread.update()` for the replacement even when working with a tool runner, because `set_messages_params()` leaves those arguments in place if you edit a value in place or give the thread's own value.